**Prompt review: an NDA triage request for Claude Cowork**

A paralegal proposed this request for screening inbound NDAs:

```
Look at this NDA and tell me if it's OK.
```

**Comment 1: "OK" has no yardstick.** Point Claude at your playbook and ask about each criterion, which makes it a fixed checklist for every NDA. The playbook and your standard mutual template should sit in one folder on your machine, selected with **+ Add folder** in the Claude desktop app. "Our standard" then means your positions on term, law and carve-outs. Claude also writes its triage card back to that folder.

**Comment 2: no outcomes are defined.** Give Claude a binary decision, either cleared and routed for signature or a list of exceptions. That lets standard paper move without a lawyer.

**Comment 3: nothing limits length.** Asking for one line per exception gives counsel a list to scan that points to the clause, instead of a memo.

The revised prompt:

```
Triage this NDA against our NDA playbook. For each criterion in the
playbook, mark whether this paper meets our standard. If everything
passes, mark it cleared and route for signature. If anything is
off-standard, list only the exceptions with a one-line reason each so
counsel reviews just those.
```

**Two optional improvements.** Put an example you like in the working folder, and Claude matches its structure and voice. Append "flag anything you're not confident about" as well, so that you know where to look first when you review the draft.